**Which values do I need to grab from the Claude Console so my backend can use the agent I built there? Just the agent's ID?**

Take two identifiers, not one. For a Claude Managed Agents (beta) agent built in the Console, copy both the agent ID and the environment ID, then reference them in your code when creating sessions. Do this once the agent works as expected in the Console. With the Python SDK, the two IDs go into `agent` and `environment_id`:

```python
session = client.beta.sessions.create(
    agent="agent_01J8XkN5uT3vHpLqRfWdY2",
    environment_id="env_01K2mPsT7hNwR4jXuLvCqD8",
    title="My first session",
)
```

The IDs above are examples, so substitute the ones that the Console shows for your own agent and environment.